A JSON parse failure on a tool input in a remote session transcript can come from the byte cap: once the Claude Enterprise Compliance API shortens a `tool_use` input, what remains is no longer valid JSON. Either skip parsing such blocks or refetch with a higher `tool_use_input_max_bytes`. Blocks shortened by that cap, or by `tool_result_max_bytes`, can be detected beforehand, because the API flags them with `"truncated": true`.